`ZoomVideo.createClient()` is where the Zoom plugin's navigation guide for the Zoom Video SDK for Web begins its summary of the SDK; the call returns the `VideoClient` singleton. The summary continues with three more points. The stream must be fetched only after joining. Media operations use `stream.` methods, while features come from `client.getXXXClient()` getters such as `client.getChatClient()`. Events are subscribed to through `client.on()`.

```javascript
await client.join(...);
const stream = client.getMediaStream();
client.on('user-added', (payload) => { ... });
```